Nothing is changed until the user has seen the change and approved it: that is how the Claude marketplace listing describes any change made by a connector that also manages ad accounts. The user is shown the change first, and it goes ahead only on approval. The connector in question is the PaidSync connector, which comes bundled with the Google Search Console by PaidSync.ai plugin.